How does a back end learn that a customer's trip to the approval page left them unlinked? In Linked billing, which is in beta on Claude Platform, a successful approval sends the browser to your redirect URI with a code to exchange. If the callback holds an `error` parameter where that code would be, the customer's Claude organization was not connected to your user profile, and there is no code to send to the token endpoint.